A regional theater company finished its run of a musical, and the stage managers want their Slack channel kept exactly as it is for next season's crew to read. The company's developer, though, has no further use for what Claude accumulated there and hesitates in case a cleanup would wipe the conversation.

Removing the channel from Claude Tag fits. It is meant for two cases: retiring a channel that used Claude, and no longer needing a channel's sessions or memory (what Claude keeps about the channel between sessions). The deletion is confined to Claude Tag's data. In Slack, the channel isn't deleted, archived, or changed, and neither is any message in it. The removal itself is irreversible. It's available through the Claude Tag API, a beta limited to Claude Enterprise organizations.